To track down a warning that Claude Code gave at startup in an interactive session, begin with the rows under the startup banner. Certain warnings about permission rules print there, for example `⚠ Deny rule Bsh matches no tool · check for typos`. If yours isn't among them, move on to the debug log. That log exists only in debug mode, so relaunch from your shell with `claude --debug-file <path>` and read the file that you named.